**Reading, changing or removing one memory**

When a client wants to read, change or remove a specific memory in a Claude Managed Agents memory store, it needs both the store ID and the memory ID. Reading uses `GET`, changing uses `POST`, and removing uses `DELETE`, each sent to `/v1/memory_stores/{memory_store_id}/memories/{memory_id}`. The beta Memories API calls these operations Retrieve a Memory, Update a Memory and Delete a Memory.